Each object in the `data` array of the Claude Compliance API List chats response (`GET /v1/compliance/apps/chats`) describes one chat through metadata fields. They are `id` (for example `claude_chat_abc123`), `name`, `created_at`, `updated_at`, `deleted_at`, `href`, `model`, `organization_uuid`, `project_id`, `tags` and `user`. The `project_id` value is a string or null. One more field, `organization_id`, is still returned but is deprecated.